**`thinking` stays fixed until the tool loop finishes**

`thinking` is the Claude API setting that configures reasoning, and one value applies for a full assistant turn, meaning the entire tool loop up to Claude's full response. Change it only for the next turn. When the setting differs between a tool call and its result, the API doesn't return an error. It serves that request with thinking off, it can strip thinking blocks that would leave the turn invalid, and cached messages miss.